**The Claude Security plugin for Claude Code: what it is and where it runs**

Claude Security is Anthropic's hosted product for vulnerability detection and patching. The Claude Security plugin for Claude Code is its in-session version. The plugin runs entirely inside the user's Claude Code session, with no separate process and no daemon.

The plugin assigns a team of agents to act as security researchers on a codebase. They map the architecture, build a threat model and hunt across every component, and each finding is independently verified before it reaches the report. Fixing is optional: confirmed findings can be turned into suggested fixes, which arrive as targeted patch files that the user reviews and applies when they choose.

This work is divided into three jobs, listed in the menu that `/claude-security` opens. *Scan codebase* covers the whole repository or a scoped part of it. *Scan changes* covers the current branch's diff, a pull request's diff with its branch checked out, or one commit. *Suggest patches* turns a report's findings into patch files.

Scans and fixes both run under the user's permissions, and the plugin adds no isolation of its own. The directory's `.git/config`, its `.claude/` settings and hooks, and its `CLAUDE.md` all apply exactly as they would in any other session. That arrangement fits code the user controls, where the question is which bugs are in the code, not whether the code is trying something. For a repository the user does not trust, such as a third-party dependency or an unfamiliar repository, Anthropic suggests running the whole session inside sandbox-runtime (github.com/anthropic-experimental/sandbox-runtime).